More than 7,000 artifacts, the tools that people create by describing them to Claude, had been built that year by the teams of a single company when Anthropic announced Claude's Explore page on December 9, 2026. Among them were playbooks for handling customer escalations, internal calculators, and dashboards that tracked Black Friday and Cyber Monday metrics. The company that Anthropic cited for this figure was Klaviyo.